**Holding plugins still during a busy week**

Noor administers Claude Desktop for an accounting firm. Her plugin marketplace lives in a GitHub repository where developers commit daily, and she wants staff to stay on today's version until the quarter closes.

In Claude Desktop v20.24353.0 (2027-01-05), the managed setting `allowedPluginMarketplaces` gained a **Sync automatically** switch in Setup for `github` and `git` sources. Turned off, it kept users on the marketplace's current commit and stored the branch or tag for later updates in `syncRef`. Only Setup reads `syncRef`.

Noor turns the switch off for her marketplace in Setup. One exception needs her attention: plugins that come from other repositories stay on a version only if they have a `sha`. She checks each such plugin, because one without a `sha` isn't held on a version by the switch.